`deploy-managed-agent.sh` is the script that deploys the Meeting Prep Agent managed-agent template from Anthropic's anthropics/financial-services repository. It uploads skills, creates the leaf workers and calls `POST /v1/agents` with the resolved config. Before running it from the template's directory, `managed-agent-cookbooks/meeting-prep-agent`, you export three environment variables: `ANTHROPIC_API_KEY`, `CRM_MCP_URL` and `CAPIQ_MCP_URL`.

```bash
export ANTHROPIC_API_KEY=sk-ant-...
export CRM_MCP_URL=... CAPIQ_MCP_URL=...
../../scripts/deploy-managed-agent.sh meeting-prep-agent
```